**Referring to earlier messages instead of repeating them**

Partway through a long channel discussion, retyping the background for a data request is unnecessary work. A person can mention something that a colleague already said higher up in the same thread and leave it at that, with no fresh description. The reference is understood because Claude Tag takes in the whole thread where the request is posted. A new message in the channel, by contrast, begins a fresh conversation and needs its own details.